**`WorktreeRemove` and branch deletion**

Your `WorktreeRemove` hook in Claude Code is where branches made by your `WorktreeCreate` hook should be deleted. Claude Code never deletes a branch that belongs to a hook-created worktree (an isolated working copy built by your hook in place of the default git behavior). The reason is that Claude Code only knows the path `WorktreeCreate` returned.